A second pause from an administrator changes who owns the pause on a self-hosted Claude Managed Agents server. If a non-administrator, such as the agent's creator, paused the agent first and an administrator then pauses it too, the pause passes to the administrator. From that point, under the built-in roles, the original non-administrator can no longer lift it; only an administrator can. The server API key counts as an administrator for this purpose.